`GetFinalMessage()` does not exist on the stream that `client.Messages.NewStreaming` returns in the Anthropic Go SDK for the Claude API. The final message is assembled by the caller: each streamed event is passed to `message.Accumulate`, a method on `anthropic.Message` that builds up the message from the events it receives.

```go
stream := client.Messages.NewStreaming(ctx, params)
defer stream.Close()
message := anthropic.Message{}
for stream.Next() {
    if err := message.Accumulate(stream.Current()); err != nil { log.Fatal(err) }
}
if err := stream.Err(); err != nil { log.Fatal(err) }
```